When a plant wants prices from its suppliers, the request for quote (RFQ) travels outward, with the plant doing the asking and the suppliers doing the quoting. That is the reverse of an RFQ that arrives from a customer. In Claude for Manufacturing, a plugin published in Anthropic's GitHub repository `claude-plugins-official`, the skill covering this outbound case is named `supplier-quote-request`.